The Migma plugin for Claude sends nothing until the user approves. Before a send, the user reviews five things: the audience, the recipient count, the sender, the subject and the final preview. After that review there are two routes. The user can send from Migma itself, or push the finished emails straight to Klaviyo, Mailchimp or HubSpot.